Building for Linked billing, the Claude Platform OAuth (beta) feature where customers' Claude organizations pay for a product's Claude usage, takes three stages in order:

1. Set up the OAuth app.
2. Link and bill a test customer.
3. Test and publish the app.

Only the app's test users can link it until it is live. For the second stage to work, the person who approves for the test customer has to be added as a test user first.